Under zero data retention (ZDR), strict tool use on the Claude API leaves a single item in cache: the JSON schema. Strict tool use is the `strict: true` tool setting that makes Claude's tool inputs follow that schema. The developer's prompts are not stored, and neither are Claude's outputs. The cached schema lasts for up to 24 hours since last use. This ZDR eligibility is qualified, with restrictions applying to Covered Models.